Nothing looks wrong when a solar installer's quote-writing service boots: the client object is created and the logs stay clean. Twenty minutes later a salesperson requests the day's first quote, and the service throws a file-not-found error.

The service uses Workload Identity Federation (WIF) on Claude Platform, where the Anthropic SDK reads an identity provider's JWT from the path in `ANTHROPIC_IDENTITY_TOKEN_FILE` and exchanges it for a short-lived token. That path does not exist. The delay has a simple cause: the SDK opens the file lazily, at exchange time, so a bad path stays hidden until the first request. Verify that the projected-token volume (the volume through which the JWT is placed on disk) is mounted, and that the variable's value matches the file's real location:

```bash
ls -l "$ANTHROPIC_IDENTITY_TOKEN_FILE"
```